**Adding an unlisted AI use case to the registry**

A proposed AI use case that is missing from the team's registry needs an entry in this shape:

```
| [use case] | [Approved/Conditional] | [conditions] | — |
```

The columns hold the use case, whether it is Approved or Conditional, and any conditions attached. Its destination is the Use case registry inside `~/.claude/plugins/config/claude-for-legal/ai-governance-legal/CLAUDE.md`. A draft of the row, offered for human review and not written in automatically, appears in the direct query output of the `policy-monitor` skill from the `ai-governance-legal` plugin in anthropics/claude-for-legal.